**`path_prefix` in `anthropic_beta_bedrock_memories`**

The optional `path_prefix` string filters what the Anthropic Terraform provider's `anthropic_beta_bedrock_memories` data source returns from a memory store: only memories whose path starts with the prefix are listed. Omitting it lists the whole store. The prefix must end with `/`, and it matches whole path segments. As a result, `/notes/` matches `/notes/todo.md` but does not match `/notes-archive/todo.md`.

```hcl
data "anthropic_beta_bedrock_memories" "example" {
  memory_store_id = "memstore_..."
  path_prefix     = "/notes/"
}
```